Socialinsider, a social media analytics plugin in the Claude marketplace, supports three kinds of work once its data has been pulled. The plugin's listing says a user can have Claude audit profiles, benchmark competitors and recap campaigns. The order matters in that description: the live engagement, reach and follower data comes from the user's Socialinsider account first, and Claude's analysis follows.